**`claude self-hosted-agent-proxy run` quits immediately with exit status 2. What does that mean?**

Status 2 points at configuration. The self-hosted Agent Proxy could not start because a setting is missing or invalid, or because it can't use the log file or the hooks folder you gave it. Read the message to see which variable is at fault, for example:

```
invalid setting: SELF_HOSTED_AGENT_PROXY_CA_FILE: required
```

That line means the required path to the interception certificate authority (CA) file was not set. The message gives the variable's name but leaves out its value, so you need to look at your environment configuration to see what was actually set before you correct it and start the proxy again.